Not everyone wants to manage containers directly when running Model Context Protocol (MCP) servers on a laptop or workstation. What counts is that the server process ends up isolated, and the choice of tool is secondary. One route is to let software do the wrapping: certain client integrations and MCP-focused runtimes put servers into containers on your behalf. If you would rather avoid containers, the options are the operating system's own process-sandboxing facilities or a lightweight virtual machine set aside for development work.